Step 0 of the tax-prep skill in Anthropic's small-business plugin confirms the mode. If the `--mode` argument (`quarterly`, `1099` or `both`) was not given, Claude is told to state the inferred mode in one line and let the owner redirect. The skill's example reads: "It's late January, so I'll prepare both the Q4 estimate and your 1099 list. Want something different?" It also says not to run a discovery interview, because the owner typed /tax-prep.